**Before I build a pipeline that provisions Workload Identity Federation on Claude Platform: what does it log in with, and is anything off limits?**

The pipeline authenticates with an OAuth bearer token carrying the `org:admin` scope. Admin API keys are rejected by the service-account, federation-issuer and federation-rule endpoints, even on read-only calls, so `x-api-key` requests won't work here. Anthropic's SDKs and the `ant` CLI send the token they find in `ANTHROPIC_AUTH_TOKEN`.

The token also has a ceiling. A federation rule, which lets an identity provider's JWTs act as a service account, has its own `oauth_scope`, and an OAuth caller may create or change a rule only when that value is `workspace:developer` or `workspace:inference`. Plan the pipeline around those two scopes and leave other rules to the Claude Console.